A README may say how a grader decides pass or fail, but a reviewer of a Claude API eval should open the grader and read it. The same goes for the settings and the cases, which are examined as they really exist in the config and the data. Looking at code, config and data in place of the README is the standing instruction for each check in an eval audit.